Until an organization adds allow rules to its managed settings, one auto mode setting in Claude Code's example HIPAA configuration file has no effect at all. An administrator who deploys `settings-hipaa.json` from the anthropics/claude-code repository without managed allow rules should expect no change in behavior from it. The setting in question is `classifyAllShell`, and the HIPAA settings example README states this condition.